**Break-even arithmetic for prompt caching on Claude Fable 5.2**

Prompt caching charges a premium to write a prompt to the cache and a low rate to read it back. How many reuses repay the premium? Take a 100,000-token product manual sent with every request.

| Handling of the manual | Rate per million tokens | Cost for 100,000 tokens |
| :-- | :-- | :-- |
| Base input | $8 | $0.80 |
| 5-minute cache write | $10 | $1.00 |
| 1-hour cache write | $16 | $1.60 |
| Cache read | $0.20 | $0.02 |

Assume one write, with every later request served as a cache read. Two uncached requests cost $1.60. With the 5-minute cache they cost $1.02, so the first read repays the premium. With the 1-hour cache they cost $1.62, slightly more than no caching. At three requests the 1-hour cache totals $1.64 against $2.40.

The $0.20 read rate is 2.5% of base input, a share that Claude Fable 5.2 has in common with Claude Fable 5.1, Claude Mythos 5.2, and Claude Mythos 5.1. It is 5% on Claude Opus 5.6, Claude Opus 5.5, Claude Sonnet 5.6, and Claude Sonnet 5.5, and 10% on other models.

Base input / output prices per million tokens are $8 / $40 for Claude Fable 5.2, $4 / $20 for Claude Opus 5.6, $2 / $10 for Claude Sonnet 5.6, and from $0.10 / $0.50 for Claude Haiku 5.5. Five percent of $4 is $0.20, so a cache read on Claude Opus 5.6 costs the same as one on Claude Fable 5.2. The manual fits all four models, since each has a 1M-token context window and 128K max output.

A different saving is the Batch API, which takes 50% off Claude Fable 5.2's input and output prices. That brings $8 to $4 and $40 to $20.